A strict parser that fails on any unfamiliar field or value is a poor fit for the beta Safety Cases API in Anthropic's Compliance API, which delivers Safety Cases and Safety Notices (messages from Anthropic). The sets of values can grow, so unknown entries have to be tolerated. Five things are subject to additions by Anthropic: fields, the values in `policy_categories`, the types of `enforcement_action`, the reasons a Safety Case closes (`status.reason.type`), and the kinds of Safety Notice (`kind.type`).